**I put an iframe pointing at my website into my MCP App's view. That should be all it takes, right?**

No. An embedded site, meaning a website that an MCP App loads in an `<iframe>` inside its view in Claude, depends on three more things:

1. You declare the site's origin in `frameDomains`, under `_meta.ui.csp` on the view's `ui://` resource.
2. You set your site's `frame-ancestors` header.
3. Claude allows that origin for your connector.

The third is a separate step from your declaration, and the site won't load until it happens. The rules depend on the connector type. A Verified directory listing has to allow the origin itself, while a custom connector added by URL needs the user to allow it in a conversation, and only where the feature is available.